**`claude_skill_auto_enabled` and `claude_skill_auto_disabled`**

In the Compliance API activity feed, `claude_skill_auto_enabled` means a skill was turned on for a member automatically, not by the member. Its `trigger` field gives the cause, such as another member sharing an eligible skill with them. `claude_skill_auto_disabled` means a skill that had been turned on automatically was later turned off for the member automatically, and its `reason` field says why. A user's own toggles are separate types, `claude_skill_enabled` and `claude_skill_disabled`, which become `claude_plugin_enabled` and `claude_plugin_disabled` for a skill that works as a plugin.